Chainguard is a software supply chain security product that appears on Claude Marketplace with the label "Powered by Claude." The company describes itself as "the trusted source for open source" and says the product is built for two kinds of users: engineers and AI agents. Its Claude Marketplace listing invites organizations to use Chainguard to secure their software supply chain.